**My understanding is that Anthropic's metrics-review skill expects a review to end in action, not just a report of numbers. Correct?**

Correct. The metrics-review skill in Anthropic's product-management plugin holds that metrics reviews should drive decisions, and it sets a plain test: "If the review does not lead to at least one action, it was not useful." The same thinking applies to individual metrics. When one is missing its target, the skill tells Claude not to stop at reporting the miss but to recommend what to do about it.